**Q: What exactly do I persist, and when, so that a crash can't repeat a side effect? TypeScript client, Claude Managed Agents, async tools, built from the "Reference: Custom Tool Loop" sample.**

Make two writes per call, both to storage that outlives your client process:

1. Save the call's event ID before you start the call.
2. Save the result before you send it.

The record matters because, with async tools, several idle events can list the same call, including one that you already started.

The "Reference: Custom Tool Loop" sample in the Python and TypeScript READMEs works with async tools, but it keeps no such record, so you have to add one. The exception is a client whose tools are all safe to repeat, which can go without it.